After a researcher at an energy company got her larger Claude allowance, her ask for it still sat in the "waiting" list. The internal admin panel's Grant button had written the new number directly and done nothing else.

In the Spend Limits API for Claude Enterprise, setting a limit with `POST /v1/organizations/spend_limits` does not transition a pending spend limit increase request. The call that resolves the request is the approve endpoint:

```text
POST /v1/organizations/spend_limit_increase_requests/{id}/approve
```

Approving writes the same per-user spend limit row that `POST /v1/organizations/spend_limits` writes, so the Grant button needs only this one call to raise the limit and close the request. Leaving the request open matters because a member has at most one `pending` request at a time, and a `pending` one blocks a new one. As a `POST` endpoint, approve needs an Enterprise Admin API key with the `write:spend_limits` scope.